**Auditing service account memberships of an archived workspace**

Auditing the memberships of a workspace that has been archived is done in the Claude API with `GET /service_accounts/{id}/workspaces`. The workspace-side listing cannot serve this purpose, because a request for an archived workspace fails with status 400. That failing request is `GET /v1/organizations/workspaces/{workspace_id}/service_accounts`, the beta organization endpoint named List Service Account Workspace Members.